Before a nightly job sends a long meeting transcript to the Claude API, its author may want to see roughly what the input will cost. The number needed for that is the count of input tokens, and it can be fetched ahead of the request. It arrives in the `input_tokens` field of the object returned by `client.messages.countTokens`, the TypeScript SDK method for the strategy called token counting.

```typescript
const count = await client.messages.countTokens({
  model: "claude-opus-5-6",
  messages: [{ role: "user", content: transcriptText }],
  system: "You write meeting minutes.",
});
const inputTokens = count.input_tokens;
```